The newest Sonnet model that either Bedrock offering lists for continuing a paused turn is Claude Sonnet 5.5, outside AWS GovCloud and, on bedrock-runtime, through InvokeModel only. A developer who needs this Messages API beta, Resumable Messages, with Claude Sonnet 5.6 won't find that version under Amazon Bedrock or Amazon Bedrock (bedrock-runtime). Microsoft Foundry (hosted on Azure) does list it, and so does Claude Platform on AWS.